During a design review at a logistics company, an architect named Walt studies the stateless redesign of the Model Context Protocol (MCP) and raises an objection. His team already has working code for one opening call, so why not keep that call and add options to it?

The authors of MCP proposal SEP-2575, "Make MCP Stateless" (created 2025-06-18, status Final), considered exactly this: a single monolithic handshake RPC with more parameters and more complex logic. They rejected it for two reasons. A do-it-all RPC is difficult to implement, test and evolve, and it forces every client, even the simplest, to be aware of the protocol's most complex features.

Walt's team should plan for separate pieces instead: `server/discover` for discovery, and the per-request `_meta` field or `subscriptions/listen` for capabilities. Protocol changes made after finalization appear in the current MCP specification and changelog, not in the SEP.